**`404 Not Found` when requesting a local session's messages**

`404 Not Found` has four possible causes on `GET /v1/compliance/apps/sessions/local/{session_id}/messages`, the Compliance API endpoint that returns transcripts of sessions run on users' machines (Claude Enterprise organizations only):

* Every call in the session has aged past the retention period.
* The session belongs to an organization that the key cannot read.
* No such session exists.
* Zero data retention is in effect for the session.

A session ID that is malformed is handled separately and produces `400 Bad Request`.